# The `web-fetch` subagent and Claude Code hooks

`web-fetch` is a built-in Claude Code subagent with a special hook rule: its `SubagentStart` and `SubagentStop` hooks run from managed settings only. A hook set anywhere else should match `WebFetch` on a tool event. Use `PreToolUse` in place of `SubagentStart`, and `PostToolUse` in place of `SubagentStop`.

```json
{
  "hooks": {
    "PreToolUse": [
      {
        "matcher": "WebFetch",
        "hooks": [
          { "type": "command", "command": "/path/to/script.sh" }
        ]
      }
    ]
  }
}
```